An investor looking at new programming tools has a standing doubt: people try a flashy product once, then go back to what they used before. She wants to know whether any launch held on to its users.

Windsurf, an AI coding platform that uses Claude, had the same worry. In Anthropic's case study the company said: "At first, we were afraid people would try this out as a novelty or demo, but after looking at the data, we are seeing very high retention numbers and users keep returning daily." Some users went further and dropped their existing IDEs, the development environments they wrote code in, to switch to Windsurf full-time. The company had not expected that transition so early. "We hoped to get there someday, but perhaps not on day two," said Anshul Ramachandran of Windsurf.